A trainer preparing billing lessons for staff in Virginia and Massachusetts wants to show how each state's Medicaid manuals are organized. The state Medicaid policy checklist in the fraud-detection skill of Anthropic's anthropics/healthcare repository describes both layouts.

Virginia's DMAS MES library holds 22 per-service manuals. Each has PDFs for Chapters I through VI, with Chapters I and III shared, and the PDF URLs embed revision dates. Massachusetts's MassHealth Provider Manual Series has about 50 manuals specific to provider types. Each type has Subchapter 4, containing the 130 CMR regulations, and Subchapter 6, containing codes. Every Massachusetts document comes as a PDF and DOCX pair, with inconsistent -N suffixes. Both states' files can be fetched with the command-line tool curl without a login.